Five of the 27 fonts that Anthropic's GitHub repository anthropics/skills attributes under the SIL Open Font License v1.1 come with a name that derivative works are not to use, called a Reserved Font Name. For four of them the reserved name matches the font's listed name: "Lora", "Libre Baskerville", "Italiana" and "Erica One". The fifth reserved name is "Plex", and it belongs to the entry copyrighted in 2017 by IBM Corp., which is IBM Plex Mono. These entries appear in the repository's THIRD_PARTY_NOTICES.md file.